**A separate switch for remote Cowork sessions**

*We enabled Cowork for our Enterprise organization, yet nobody can run tasks remotely. Did I miss something?*

Probably the second switch. Where Chat and Cowork are separate options, sessions that run remotely on Anthropic's infrastructure are controlled by **Cowork in the cloud**, found in **Organization settings > Cowork**.

Its default depends on the plan. On Enterprise plans it is off until an owner turns it on. On Team plans it is on by default, and an owner can turn it off at any time. On Enterprise, members whose role is set to Custom also need a custom role that includes the Cowork in the cloud capability.

For organizations that have enabled HIPAA, the Unified Claude Coverage for HIPAA customers terms say whether Cowork in the cloud is available.